Weeks ago, while creating the OAuth app for a warehouse-returns portal, a developer clicked **Skip for now** at the client authentication screen. She is writing a pre-publish checklist and wonders whether that choice still matters.

It does. The portal has a back end, so its app is a confidential client, and Sign in with Claude (in beta) expects a confidential client to have client authentication configured before it's published. On the app's **Client authentication** tab in the Claude Console, she either creates a client secret or sets up a signed JWT issued by her identity provider. A public client, which sends no credential, skips this.

Her checklist needs a second line: be in the organization's default workspace when submitting. From any other workspace, the Console is unable to send the review.